A white-label helpdesk vendor gives each client company its own workspace on Claude Platform. When one client leaves, the vendor's attempt to remove that client's record is refused with a `400`.

The likely cause is the workspace link. The record is a user profile, the object with a `uprof_` ID that represents an end customer, and a workspace can have one attached. While a profile is attached to a workspace that hasn't been archived, the API refuses `DELETE /v1/user_profiles/{id}` with a `400`. Every workspace that has the profile attached must be archived before the delete is accepted.

The vendor can archive in two ways: through the Admin API, which requires admin access, or in the Claude Console. Archiving is irreversible and stops all requests through that workspace, so the team should first take out the data it still needs.